Amazon Bedrock developers who upgrade a computer use agent from Claude Sonnet 5.5 or Claude Haiku 5.5 to Claude Sonnet 5.6 can hit a breaking change. Their current model accepts an older tool version on Bedrock that the new model refuses with a 400 error. On Claude Sonnet 5.6, computer use runs through `computer_toolset_20260801`, so look in the Bedrock code for `computer_20251124` and replace it with that toolset.